**Sending messages from a chat app into Claude Code**

To have an external system like Telegram push messages into a Claude Code session through a plugin, start with one of the plugin's MCP servers. Then add a manifest entry that binds to that server; the entry can also ask the user for settings of its own. The combination of the MCP server and the entry is called a channel, and the manifest key that holds the entry is `channels`.